**A project with 5,001 sessions cannot be deleted through the Compliance API**

Above 5,000 sessions, a project in the new projects experience is refused by the Claude Compliance API's delete endpoint. The same happens when one of its chats is connected to the owner's computer, or when it holds a session the endpoint cannot remove, like another user's thread session (owned or started by them) or a computer-connected thread. No data is removed by the failed call, earlier session deletions are not undone, and a retry loop sees an identical answer while the cause remains. The answer is 409 Conflict: "sessions attached to it that this API cannot delete."